**Routing Claude SDK spans to a test-only tracer provider (C#)**

*In my integration tests I build a separate OpenTelemetry tracer provider and want to hand it to `AnthropicClient`. I've been through the client's options twice. Am I blind?*

You haven't missed it: the Anthropic C# SDK has no tracer-provider option. The connection is made from the provider's side. A tracer provider subscribes to the SDK's source name, `com.anthropic.sdk.csharp*`, with `AddSource`, and the SDK's spans go to it:

```csharp
using var tracerProvider = Sdk.CreateTracerProviderBuilder()
    .AddSource("com.anthropic.sdk.csharp*")
    .AddConsoleExporter()
    .Build();

AnthropicClient client = new();
```

Nothing about `tracerProvider` is passed to `client`. Keep in mind that delivery isn't exclusive. Every tracer provider that adds this source receives the SDK's spans, so another subscribed provider gets them as well as your test one.